`--push` is a flag of `claude plugin tag`, the Claude Code command that creates a plugin's release tag in git. It sends the new tag to a remote after creating it. The companion flag `--remote <name>` chooses the remote and defaults to `origin`. Without `--push`, Claude Code prints the push command for you to run yourself. A failed push doesn't undo the tag: it still exists locally, and the command exits with an error.

```bash
claude plugin tag plugins/formatter --push
```